Brand Voice, the Tribe AI plugin for Claude Cowork, has three features, and a separate slash command starts each one. Brand Discovery searches for brand materials, Guideline Generation turns materials into guidelines, and Brand Voice Enforcement writes content against them. The commands, in that order, are:

```
/brand-voice:discover-brand
/brand-voice:generate-guidelines
/brand-voice:enforce-voice
```